**Q: I've written plenty of deploy scripts but few Claude Code slash commands. What's the suggested way to handle tests failing partway through a deployment command?**

The advanced-workflows reference in the command-development skill of Anthropic's plugin-dev plugin calls its approach Graceful Failure. The deployment command runs the tests using the slash-command bash execution syntax, checks the exit status, and on failure asks the user what to do:

```markdown
## Step 1: Tests
!`npm test`

if [ $? -ne 0 ]; then
  ERROR: Tests failed

  Options:
  1. Fix tests and retry
  2. Skip tests (NOT recommended)
  3. Abort deployment

  What would you like to do?

  [Wait for user input before continuing]
fi
```

Skipping the tests is offered but marked NOT recommended. The command waits for an answer before going on, and its second step, the build, continues only if the test step succeeded.